**Python SDK: getting at response headers**

*How do I print the workspace ID for a Messages API call in Python? I don't see how to reach the HTTP headers.*

Go through `with_raw_response`, which gives you a response with a `headers` attribute, and read `anthropic-workspace-id` from it:

```python
import anthropic

client = anthropic.Anthropic()

response = client.messages.with_raw_response.create(
    model="claude-opus-5-6",
    max_tokens=1024,
    messages=[{"role": "user", "content": "Hello, Claude"}],
)
workspace_id = response.headers.get("anthropic-workspace-id")
print(f"Workspace ID: {workspace_id}")
```

Before running it, check what `ANTHROPIC_API_KEY` holds. This example needs a key scoped to a single workspace, not an Admin API key. The printed line looks like `Workspace ID: wrkspc_01JwQvzr7rXLA5AGx3HKfFUJ`, and that ID is the workspace your key resolved to, whether it's the default workspace or one your organization created.